While writing the code that carries out close-up captures for a desktop agent, a developer has to decide how to read the four numbers that describe the area to crop. Are they positions on the monitor's own pixel grid, or positions in the screenshot?

In the Claude Messages API, the computer toolset's `zoom` action answers this directly: its region coordinates are in the full-screenshot space, not physical display pixels. The input, `ComputerZoomInput`, has a `region` field that is an array of numbers with `minItems: 4` and `maxItems: 4`, so it always holds exactly four values in the order (x0, y0, x1, y1). They describe the rectangular region to capture:

```json
{ "region": [100, 80, 420, 300] }
```

The developer should therefore interpret those four values against the full screenshot.